Every quarter a product analyst spends hours matching survey scores to hundreds of written comments before briefing executives.

Thomson Reuters CTO Joel Hron described, in a Q&A with Anthropic, how teams handle this with Cowork, Anthropic's tool that lets Claude work autonomously on files. For product analytics on NPS data, they supply an Excel file of survey scores and written feedback with a prompt such as:

"Compare performance across quarters, identify major themes in the comments, highlight what is changing, and draft a summary for a leadership readout."

Cowork analyzes the structured data, groups the comments into themes tied to the numbers, and returns a structured analysis and draft narrative that can be shaped into a memo or presentation. Hron stressed that it is not publish-without-review: teams validate the numbers and refine the narrative.